**Format rules for the `iss` parameter in MCP**

The `iss` parameter names the issuer, meaning the authorization server, in a Model Context Protocol (MCP) authorization response. SEP-2468 (created 2026-03-25, Final) sets two MUST requirements on its value. It has to match exactly the issuer identifier that the server advertises through metadata discovery. It also has to be a URL with the `https` scheme and no query or fragment components, as RFC 8414 Section 2 describes.